# Briefing: the create-cowork-plugin skill

**What it is.** create-cowork-plugin is a skill inside the cowork-plugin-management plugin, published in Anthropic's GitHub repository anthropics/knowledge-work-plugins. It guides a user through building a new plugin from scratch by conversation in a Cowork session, and it finishes by delivering a ready-to-install `.plugin` file.

**What it needs.** The skill requires the Cowork desktop app environment, with access to the outputs directory, because that access is needed to deliver the final `.plugin` file.

**How the work is organized.** The conversation moves through five phases:

1. Discovery: understand what the user wants to build.
2. Component Planning: determine which component types are needed.
3. Design & Clarifying Questions: specify each component in detail.
4. Implementation: create all plugin files.
5. Review & Package: deliver the `.plugin` file.

**Who the plugin is for.** Claude Cowork is a desktop app for doing knowledge work. Its plugin schema is shared with Claude Code's plugin system, but the skill reminds Claude that the target is Cowork. It notes that Cowork users will usually find skills the most useful, while agents are uncommonly used and hooks are rarely used there.

**How Claude is told to speak.** The skill instructs Claude to keep all user-facing conversation in plain, nontechnical language and to frame everything in terms of what the plugin will do. Implementation details such as file paths, directory structures or schema fields are to stay out of the conversation unless the user asks for them.